**Decision guide: starting with a self-hosted sandbox for Claude Managed Agents**

A self-hosted sandbox is a customer-controlled environment in which Claude Managed Agents runs its tools. Three questions cover the basics of adopting one.

**1. Does the release apply to you?**
Anthropic published the feature in its changelog on May 19, 2026, for the API account type. It launched as a public beta, so check that a beta-stage feature suits your project before going further.

**2. Who will handle compute and isolation?**
There are two routes:

- *Your own infrastructure.* Pick this if you want to run the sandbox yourself.
- *A managed provider.* Pick this if you want another company to handle compute and isolation. The providers Anthropic gave as examples are Cloudflare, Daytona, Modal and Vercel.

**3. Where do you create it?**
Open the Claude Console and go to the Environments page. That page is where a self-hosted sandbox is created.

**Example.** A team building on an API account wants to configure the environment where its agent's tools run, but it does not want to operate the compute itself. It accepts the public beta status, selects Modal as its managed provider for compute and isolation, and creates the sandbox from the Environments page in the Claude Console. A second team that prefers to run the sandbox on its own infrastructure skips the provider and starts from the same Console page.